A small architecture practice runs its link between Claude and a drawings database on one server with containers. The administrator has received a replacement for a leaked credential and needs to know which file it belongs in and with what permissions.

On a Docker Compose install of a Claude Enterprise MCP tunnel, the connect token lives in `data/connect-token`. Run this from the deployment directory:

```bash
(
  sudo -v && printf 'Connect token: ' && read -rs TOKEN; echo
  [ -n "$TOKEN" ] && printf %s "$TOKEN" |
    sudo install -m 0400 -o 65532 -g 65532 /dev/stdin data/connect-token &&
    sudo ls -l data/connect-token
)
```

The token is read silently and piped to `install`, which writes the file with mode `0400`, owner `65532` and group `65532`. The closing listing should show the current time and a size above zero. Recreating the tunnel client comes next.